Which model ID gives Claude Fable 5.2 its higher output rate on Microsoft Foundry? Appending a suffix to the usual ID gives the answer: `claude-fable-5-2` becomes `claude-fable-5-2-fast`. The pattern repeats for two other models, with Claude Mythos 5.2 as `claude-mythos-5-2-fast` and Claude Opus 5.5 as `claude-opus-5-5-fast`. These are the fast mode model IDs for Claude in Microsoft Foundry, where the deployment sets the speed. Requests sent to a deployment of a `-fast` model leave out `speed`, and fast mode is charged at premium pricing.